The auth-conflict warning in Claude Code can appear at startup and names two credential sources. It lists a step to take, and you should follow the step that corresponds to the credential you want to use. This can come up while you are setting up an LLM gateway credential and are also signed in to claude.ai. Run `/status` to confirm which credential source is active.